**Briefing: when asset-comps enumeration stops and what it reports as missing**

**Purpose.** Enumeration is Phase 1 of the asset-comps skill in Anthropic's anthropics/life-sciences repository. It applies when `progress.json` doesn't exist or `current_phase == "enumeration"`, and it seeks all potential competitors of a subject drug asset, treating over-inclusion as better than missing a key one.

**Two exits.** The phase ends at saturation, when more searches yield no new competitors, or when it has used its share of the budget in SKILL.md. After a budget exit, `anomaly_flags` must note which strategies went untried.

**Three conditions for saturation.**
- Multiple strategies were tried: registry search by indication paged through all results, ChEMBL target and drug search on the subject's target and related pathway targets, web searches for landscape overviews and treatment guidelines, and sponsor searches.
- Cross-validation queries such as "[indication] competitive landscape [current year]" and "[target] pipeline" return no new names.
- The list spans same-target programs, standard-of-care drugs, adjacent mechanisms, the Phase I/II/III pipeline, withdrawn or failed programs, non-US programs, and private and academic sponsors.

**Non-US coverage.** A US-centered ClinicalTrials.gov search misses programs, so the skill names the WHO ICTRP search portal, which pools national and regional registries, followed by the EU's CTIS, China's CDE drug trial platform (chinadrugtrials.org.cn) and ChiCTR, or Japan's jRCT. Approvals granted only outside the US are checked at EMA, Japan's PMDA, China's NMPA or in the sponsor's announcement.

**Unreachable sites.** Claude is told to use the address a search returns instead of building URLs. A site that can't be reached or read is noted in `anomaly_flags`, so it shows in the report's Gaps, and it is not counted as searched.